Senior Digital Skills Class is a plugin listed in the Claude marketplace on claude.com. Its maker is Lex from SigmaStudioz. The listing describes its job in four verbs: plan, fund, run and measure. What it plans, funds, runs and measures is a hands-on class that teaches digital skills to older adults. The listing page offers an "Add to Claude" link for the plugin.